Every month, elected councils of nannies, cleaners, and home care workers shape product decisions for an AI tool made for their workforce. There is one council per sector, and all three join an AI working group. Alistair Stephenson of the National Domestic Workers Alliance (NDWA) said these bodies are built into NDWA's working cycles and are not "a group we send the PDF off to." This is how worker governance operates for Ask Aya.